A finance manager at a nonprofit with twelve staff, based in a middle-income country, has to put a monthly AI cost into next year's budget. The Claude for Nonprofits Team plan serves organizations purchasing 2 to 150 seats, with a minimum of 2 seats, so a team of twelve fits. It has two prices. "Nonprofit standard" costs $8 per user per month. "Nonprofit access" costs $3 per user per month and is for nonprofits based in low- or middle-income countries, which is the rate this manager would look at. The budget line needs some room, because the listed prices don't include applicable tax, and Anthropic can change prices and plans at its discretion. Usage limits also apply.